Which kind of server-side summarization should a long Claude API session use? The answer begins with availability, because the preferred form depends on what the platform in use offers, and Anthropic's Compaction documentation records status and platforms. Compaction, the summarize-and-continue edit, comes in a token-threshold form and an on-demand form. Wherever the platform provides it, the docs favor on-demand compaction.